The advisor tool (beta) enforces data retention rules on the advisor, the model that an executor model consults mid-generation. If the advisor is a Covered Model such as Claude Opus 5.6, and the organization or workspace doesn't meet that model's data retention requirement, the request fails. Covered Models need 30-day retention unless the organization qualifies to use them with zero data retention.